Sam is used to writing approvals for Claude Code as short strings like `Bash(npm test)`. Now a script has to save such an approval for him, and he is about to paste the string straight into its JSON output.

The script is a `PermissionRequest` hook, and it changes rules through permission update entries returned in `updatedPermissions` on an `"allow"` decision. In an entry's `rules` array, each permission rule is an object: the tool's name goes in `toolName` and any specifier goes in `ruleContent`. The rule `Bash(npm test)` becomes:

```json
{ "toolName": "Bash", "ruleContent": "npm test" }
```

The rules `Bash` and `Bash(*)` both match the whole tool, so each is written without a specifier:

```json
{ "toolName": "Bash" }
```

Sam wants only the test command approved, so he uses the first form with `ruleContent`.